SEP-990 is a Model Context Protocol (MCP) proposal titled "Enable enterprise IdP policy controls during MCP OAuth flows", where IdP stands for identity provider. Aaron Parecki (@aaronpk on GitHub) authored it, and it was created on 2025-06-04. Its type is Standards Track, it lists no sponsor, and its pull request is #646 in the modelcontextprotocol/modelcontextprotocol repository. The proposal has reached Final status, which means its text records the design as accepted and is not updated for later protocol changes.